**Once I add an API key filter to my Claude usage query, the activity from the Claude Console disappears. I tried passing "null" in my head, but what's the real syntax?**

Add an empty entry to the filter. Requests made without an API key, such as from the Claude Console or with a Workload Identity Federation token, have `api_key_id: null`, so a list of key IDs doesn't match them. In the beta Usage and Cost Analytics API, `api_key_ids[]=` with nothing after the equals sign includes that keyless usage:

```text
api_key_ids[]=apikey_01Rj2N8SVvo6BePZj99NhmiT&api_key_ids[]=
```

One filter's values combine with OR, so this query string matches requests the named key authenticated as well as usage that has no API key.